Finding a course on a given topic, seeing what learning material exists for a product such as Claude Code, or being walked through a tutorial can all be done by asking Claude directly. Requests like these draw on Anthropic's free learning site at academy.claude.com, and they are served by the Claude Academy connector, which appears in the marketplace on claude.com.